Zoom Revenue Accelerator has five team read scopes in the Zoom plugin's granular-scopes reference, kept in Anthropic's knowledge-work-plugins repository. Each granular OAuth scope maps to one endpoint:

- `zra:read:team:admin` is for Get Team Detail.
- `zra:read:team_list:admin` is for List Account Teams.
- `zra:read:team_members:admin` is for List Team Members.
- `zra:read:team_managers:admin` is for List Team Managers.
- `zra:read:unassigned_team_users:admin` is for List Unassigned Team Users.